A much wider set of organizations than the Project Glasswing partners can put an Anthropic model to work across their codebases. The Glasswing partners had earlier received Claude Mythos Preview, which by Anthropic's account can equal or exceed elite human experts in discovering and exploiting software vulnerabilities. The broader group gets Claude Opus 4.7, described by Anthropic at the time as its most powerful generally available model, through the public beta of Claude Security.